"Yes", "No", and "No, and tell the agent why" are the choices a developer sees when a Claude Managed Agents tool call is held for approval and a terminal is attached to the session. A call is held this way under the `always_ask` permission policy, and also under `auto` if no determination was reached. The choices belong to the "Allow tool call?" prompt, which takes over the input line of the `ant` CLI's `ant beta:sessions connect`.